**Q: Newbie here! I want to send Claude Haiku 4.5 a photo of a whiteboard and get a cleaned-up picture back. Possible?**

Half of that works. Claude Haiku 4.5 takes text and images as input, so the whiteboard photo can go in. Its output is text only, so you would get back a transcription or a written description, never an image.

That text can run up to 64K tokens, which is the max output for Claude Haiku 4.5 on the synchronous Messages API. If you want your code to look up limits and capabilities like these instead of relying on remembered numbers, the Models API lets you query them programmatically.